"You have reached your API usage limits" is how the message opens when the Claude API has paused an organization's usage over monthly spend. The text goes on to cite the monthly threshold tied to the organization's API tier and to name a return time, such as "2026-09-01 at 00:00 UTC". It arrives in an HTTP 429 body with three top-level fields, abbreviated here:

```json
{"type": "error", "error": {"type": "rate_limit_error", "message": "You have reached your API usage limits: ...", "details": {"error_code": "enforced_spend_limit_reached"}}, "request_id": "req_..."}
```

This response means the tier's monthly spend cap has been reached.